**We're supporting the Claude API, AWS and Google Cloud from one codebase. Do I need a separate payload builder per platform for sending Managed Agents session messages?**

One builder is enough. Anthropic's examples for the beta Send Events endpoint use an identical JSON body on the Claude API, Claude Platform on AWS and Google Cloud (Anthropic managed):

```json
{"events": [{"content": [{"text": "Where is my order #1234?", "type": "text"}], "type": "user.message"}]}
```

Your per-platform code covers the URL, authentication and workspace. The Claude API example calls `api.anthropic.com` with an Anthropic API key as a bearer token. The AWS example calls `aws-external-anthropic.$AWS_REGION.api.aws` with SigV4 signing and an `anthropic-workspace-id` header. The Google Cloud example calls `claude.googleapis.com` with a `gcloud` access token and puts the workspace ID in the path.